Getting a Zoom meeting's SIP URI with passcode is matched to a `write` scope, `meeting:write:sip_dialing`, in the granular OAuth scopes reference that the Zoom plugin for Claude carries. Updating a participant's Real-Time Media Streams (RTMS) app status maps to `meeting:update:participant_rtms_app_status`, and listing upcoming meetings maps to `meeting:read:list_upcoming_meetings`. No `:master` form is given for these endpoints, so the only suffixed names listed are:

```
meeting:write:sip_dialing:admin
meeting:update:participant_rtms_app_status:admin
meeting:read:list_upcoming_meetings:admin
```